Gabriela teaches a programming workshop with Claude Code on the projector. The suggested next prompts distract her students, who read them instead of thinking up their own. She wants them off during class and back on at home, and she keeps typing "settings" when she looks for the options.

The feature on her screen is prompt suggestions. Claude Code 2.0.71, released December 16, 2025, added a toggle in `/config` to enable or disable them. The same release added `/settings` as an alias for the `/config` command, meaning a second name for the same command. Either of these gets her there:

```
/config
/settings
```

Gabriela opens one, disables prompt suggestions before class, and enables them again with the same toggle afterwards.